Gift hints tend to get lost in old texts and notes: a spouse names a skincare brand she wants to try, or a child sends a message about basketball shoes. Claude can look through those notes and messages and pull out anything that resembles a hint. The search depends on Claude for Desktop running on a Mac with two extensions installed, one called Read and Write Apple Notes and the other called Read and Send iMessages.